If unchanged prompts show about 30 percent more tokens after you move off a model older than Claude Opus 4.7, the tokenizer explains it. How far the number rises varies with what the prompt contains. The higher counts are the ones that usage and billing reflect. This applies to the 5, 5.1, and 5.2 versions of both Claude Fable and Claude Mythos, which share the tokenizer that debuted with Claude Opus 4.7.